**`Read(...)` and `Edit(...)` path rules**

`Read(...)` and `Edit(...)` are the path-pattern permission rules in Claude Code, and each one reaches more tools than its name suggests.

```
Read(~/secrets/**)
Edit(/src/**)
```

The `Read` form applies to four tools: Read, Grep, Glob and LSP. The `Edit` form applies to three: Edit, Write and NotebookEdit. The specifier in parentheses is a path pattern in both cases, so a single rule governs its whole group of tools on the matching paths.